Watching what happens in Claude Cowork, where people and Claude collaborate on long-running tasks and shared workspaces, is possible through OpenTelemetry. Someone asking how to keep track of Cowork activity should look for that name. Monitoring with OpenTelemetry is a supported capability of Cowork and has a dedicated Help Center article.